A news aggregator's developer scores how closely articles match a reader's search. His Python code divides every dot product by the two vector lengths, as the cosine formula requires. The vectors are embeddings from Voyage AI by MongoDB, which he uses because Anthropic does not offer an embedding model.

The division changes nothing here. Voyage AI embeddings are normalized to length 1, so dot-product similarity and cosine similarity are the same, and the dot product can be computed more quickly. NumPy's `np.dot` is sufficient:

```python
import numpy as np
import voyageai

vo = voyageai.Client()

documents = ["City council approves new bike lanes.", "Storm delays harvest."]
doc_embds = vo.embed(documents, model="voyage-4", input_type="document").embeddings
query_embd = vo.embed(["cycling news"], model="voyage-4", input_type="query").embeddings[0]

similarities = np.dot(doc_embds, query_embd)
```

Each value in `similarities` is already the cosine similarity between one article and the search text.